The finance director of a retail chain is preparing next year's forecast. Her company's Claude Enterprise member list shows Standard and Premium seats, and she copied that same split into the renewal line.

The split won't carry over. Standard/Premium seats and Chat-only seats on Claude Enterprise plans are no longer available for new contracts. Both legacy plan types move to the single Enterprise seat at their next renewal. That seat is priced per user per month, billed annually, and includes Claude on web, desktop and mobile as well as Claude Code.

She should forecast one seat type from the renewal date onward. HIPAA-ready Enterprise organizations are the exception: they keep separate Chat and Chat + Claude Code seat types and aren't eligible for the single Enterprise seat billing model.